**Finding the rules for retiring parts of MCP**

Priya manages a team that ships a Model Context Protocol (MCP) server for a logistics product. Her roadmap spreadsheet has a column called "might disappear", filled with guesses from chat threads. She wants a written rule for how parts of the protocol are retired.

The MCP Feature Lifecycle and Deprecation policy is that rule. It defines how a feature of the MCP specification is deprecated and later removed, and it sets out the obligations that follow for SDKs. The policy was adopted by SEP-2596, a Specification Enhancement Proposal (SEP), and changing it takes a Process SEP. For her spreadsheet, Priya can replace the guesses with the Deprecated registry, which lists the features that are currently Deprecated or scheduled for removal.